Organization model restrictions (Claude Enterprise plans, Claude Code v2.1.187 or later) remove a restricted model from the `/model` picker in Claude Code. A member can still name that model through the `--model` flag, the `ANTHROPIC_MODEL` environment variable, or the `model` setting, but the session starts on an allowed model and shows this notice:

```
Model "<name>" is restricted by your organization's settings. Using <model> instead.
```